**Revoking a mystery CA doesn't close the matter**

An Owner or Primary Owner revokes a certificate authority (CA) on a Claude Enterprise MCP tunnel, but no one knows where it came from. More work remains. The only explained leftover of this kind is a single **Certificates** entry matching a CA that an install lost, and then only if the key couldn't be exposed. A CA with no explanation, revoked or not, calls for the procedure to respond to a compromised tunnel. This applies to research preview tunnels beginning with release 3.0.0.